**Showing an interactive chart or map in a Claude conversation**

A developer may want people to interact with a map or a chart directly within their conversation with Claude. The MCP (Model Context Protocol) server behind the connector can render that interface there, and no second server is needed, because the UI is built into the existing one. Nothing requires a connector to offer it. Interactive UI delivered this way is called an MCP App.